**Is it possible to have both on Claude Haiku 5.5: thinking off for speed, and a different effort level on each turn?**

Not together; you have to pick one. Effort is the main control for how much Claude Haiku 5.5 thinks. On platforms that support it, you can change the level mid-conversation with a per-message `output_config`, and the prompt cache is preserved.

That feature depends on adaptive thinking. With `thinking: {"type": "disabled"}`, effort is fixed for the conversation, and a per-message `output_config.effort` at a different level returns a 400 error.

If turn-by-turn control matters more, omit the `thinking` field or send `thinking: {"type": "adaptive"}`. For the turns where speed counts, choose a lower level such as `low`, which reduces thinking and is the fastest setting on Claude Haiku 5.5.